The code-reviewer agent is the quality-review specialist in Feature Dev, a feature development plugin in the Claude marketplace. It catches three kinds of problem: bugs, security issues, and convention violations. Its findings are confidence-scored, meaning that they are reported with a score for confidence attached.